A developer watching the message stream of a Claude Agent SDK query may notice a tool call that appears nowhere in their own code. When the query sets `outputFormat` (TypeScript) or `output_format` (Python) to ask for schema-validated JSON, such a call is expected: it is how the agent hands over its answer. Claude Code supplies the tool to the session, and its name is `StructuredOutput`.